**Q: Back from lunch, and my Claude Code project has a pile of threads going. How do I tell which ones need me without opening each?**

Open the Overview pane. It shows which threads finished, which pull requests are ready for review, and which thread is waiting for your answer. The threads that need something from you are listed under **Waiting on you**, so that's the place to start after time away.

Threads are the sessions that Claude starts for each task in a project, and they run in parallel, so several can change state while you're gone. The Overview pane is part of Claude Code Projects, in public beta on Pro, Max, Ultra, Team, and Enterprise plans.